**Forced tool use, async tools and the tool search tool**

Forced tool use makes Claude call a tool instead of answering directly, and it can require one specific tool. Async tools let an application answer a slow tool call right away and send the tool's result once it is ready, while Claude keeps working. Both are Claude Messages API features. The tool search tool, a Claude Platform feature, lets Claude search the developer's tool catalog and load only the tool definitions that it needs.